Marcus, a freelance developer, returned to a client's MCP server after a long break and pushed a new version tag. The GitHub Actions run failed with the words "invalid audience". He spent an hour suspecting his credentials and was about to regenerate every token in the repository.

The message has a different cause. When a workflow that publishes to the MCP Registry reports "invalid audience", the `mcp-publisher` binary it is running is too old for that registry deployment. `mcp-publisher` is the command-line tool that logs in to the registry and publishes the server, and the example workflows pin it to one release through an environment variable:

```yaml
env:
  MCP_PUBLISHER_VERSION: v1.8.1
```

So the place for Marcus to look is that pinned release, which needs updating to a compatible one. The MCP Registry is in preview, and breaking changes may occur before general availability.